**To be thorough, should my Claude revoke request include the token, the connection ID and a type hint?**

Send one target, not several. The Claude Platform OAuth (beta) revocation endpoint, `https://auth.claude.com/v1/oauth/revoke`, expects your client authentication parameters and exactly one of these:

- `connection_id`: an `ocon_` ID, which ends that one connection of your app.
- `user_profile_id`: a `uprof_` ID, which ends every connection your app has on that user profile.
- `token`: an access or refresh token, which ends the connection it belongs to along with all of that connection's tokens.

`token_type_hint` is accepted but ignored, so it changes nothing. One exception applies to `token`: an access token from a connection approved with the deprecated `org:billing_attribution` scope ends only itself.